A security engineer is sketching where Claude Code self-hosted runners should live once their traffic goes through a proxy. Her draft puts the runners on the same host as the orchestrator that starts them, to save a machine, and she wonders whether that exposes the environment's secret.

Behind a self-hosted Agent Proxy (public beta), the arrangement to use is on-demand runners, each started on a different host from the orchestrator that starts it. That separation keeps the environment secret off the runners.

One question comes before the layout: whether the runners need to register directly. A wrapper script that runs `decode-token` is an example of such a need, so she checks for that first and then finalizes the plan. She also applies the hardening steps for self-hosted deployments.